**An unattended job stuck on a delete command**

A release engineer runs Claude Code overnight with nobody at the keyboard. One run reaches a file deletion that is flagged as dangerous. In the morning he wants to know which command caused it and how an unattended run could get past such a point.

Claude Code 2.1.277 improved the dangerous-rm permission prompt, the one raised for a risky `rm` command, in two ways. The prompt now names the flagged `rm` command. It also suggests a guard, written in this form:

```bash
${VAR:?}
```

The stated purpose is to let headless runs recover. A headless run is one started with `-p`, like his overnight job. On 2.1.277 or later, the prompt in his run contains both the specific command that was flagged and the suggested `${VAR:?}` guard.